**Questions from a developer parsing Claude's tool-call events by hand**

These answers are for a direct Messages API integration that sets `"stream": true` and reads server-sent events (SSE) without an SDK. Amazon Bedrock's `bedrock-runtime` endpoint does not stream plain SSE. The events quoted come from an example `claude-opus-5` request with a `get_weather` tool.

*How do I know that a tool call has started?*
A `content_block_start` event arrives whose `content_block` has the type `tool_use`. It gives you the call's `id` and the tool's `name` at once:

```sse
event: content_block_start
data: {"type":"content_block_start","index":1,"content_block":{"type":"tool_use","id":"toolu_01T1x1fJ34qAmk2tNTrN7Up6","name":"get_weather","input":{}}}
```

*Why is `input` empty there?*
The opening event holds `{}` because the arguments come afterward. They travel in `content_block_delta` events whose delta type is `input_json_delta`, and each delta carries a string fragment in `partial_json`.

*Can I parse each fragment as it lands?*
A single fragment is not complete JSON. The example begins with an empty string and cuts the city name in the middle, sending ` Francisc` and then `o,`. Join the strings and parse them once `content_block_stop` arrives, or use a partial JSON parser.

*When is it time to run the tool?*
Wait for `message_delta`. The `stop_reason` in `message_start` is `null`, and the real value comes near the end, right before `message_stop`:

```sse
event: message_delta
data: {"type":"message_delta","delta":{"stop_reason":"tool_use","stop_sequence":null},"usage":{"output_tokens":89}}
```

Run tool calls only when that value is `tool_use`. With a strict tool call, the input might arrive all at once at the end, and the block can stay open with no `content_block_stop`.

*Why are there gaps between argument events?*
By default the API buffers each key and value in `input` until it is complete. Fine-grained streaming for parameter values is also supported, and you turn it on for individual tools with `eager_input_streaming`.